An engineering lead at a growing startup had a chat-based assistant that worked well for a small audience, and he worried about what would happen to costs and uptime as usage climbed. He wanted to hear from a team already running something similar for an enormous number of people.

The Code w/ Claude 2026 session "Inside Canva AI: Architecting an agentic system for tens of millions of users" addresses that question. In it, Danny Wu, Head of AI Products, walks through the architecture behind Canva AI, which the session description presents as a fully agentic, conversational platform that leverages Claude and serves tens of millions of users a month. Wu covers the cost and reliability tradeoffs that come with operating at this scale, and what the team would do differently building it from scratch today. The session page is at https://claude.com/code-with-claude/session/tyo-inside-canva-ai.